A bug in Elena's `WorktreeCreate` hook, the script that tells Claude Code where a session's isolated working directory lives, made it print her home directory. Her project sits somewhere beneath that folder. Claude Code refused the path with a message that says `it contains the protected checkout`.

This ending means the refused directory is a parent of the main checkout, and a home directory is a typical example. Elena must not delete it, since her main checkout is inside.

The fix is to change the worktree path so that the worktree no longer encloses the checkout. In her case she corrects the path that the hook returns. If the refusal had come from Claude entering a worktree mid-session, the thing to change would be the target of the `EnterWorktree` tool.